**How to run a Claude Agent SDK agent as a single batch job**

This procedure uses Tier 1a, the ephemeral mode of the Claude Cookbook recipe "Hosting your agent". The Python research agent answers one prompt inside a container and stops, with no server, sessions or state.

1. Create `hosting/.env` from `hosting/.env.example` and set `ANTHROPIC_API_KEY`. The file is gitignored. The hosting layer defaults to `claude-sonnet-4-6`; add `MODEL=claude-opus-4-6` to match the original research agent's configuration.

2. Build the image from the `claude_agent_sdk/` directory:

```bash
docker build -f hosting/Dockerfile -t research-agent .
```

3. Run it. The key travels in through the env file, and the question through an environment variable named `PROMPT`:

```bash
docker run --rm --env-file hosting/.env \
  -e PROMPT='What is the Claude Agent SDK, in one paragraph?' \
  research-agent
```

4. Read the output. The command gives `entrypoint.sh` no `serve` argument, so `run_once.py` executes, invoking `research_agent.agent.send_query()` on the contents of `$PROMPT`. The container prints the result and finishes with exit code 0.

5. Attach the command to whatever should trigger it. A container that starts, works and exits behaves like a command-line tool, so it fits a cron schedule, a worker that pulls from a queue, a CI pipeline step, or any other spot where you would call a CLI.

This mode is sufficient as long as the task is job-shaped and the invocations are independent of one another. A nightly report meets that condition. A conversation in which the second message refers to the first does not, and needs the server-based Tier 1b instead.